Scores for Hannah's recipe-scaling plugin wobble from one test to the next, and the suite takes her whole lunch break. She wants more samples per scenario and less waiting.

Two options of `claude plugin eval` (Claude Code v2.1.269 or later) address this. `--runs <n>` sets how many times each case runs in each arm, an arm being one side of the comparison with and without the plugin. The default is each case's own `runs` value, or 3 if the case has none. `-j, --concurrency <n>` sets how many agent sessions run at once, from 1 to 8, and defaults to `1`.

```bash
claude plugin eval --runs 5 -j 4
```

Hannah should bear in mind that the concurrent sessions share her rate limit.